Kilo by Anaconda works in four places: VS Code, JetBrains, the CLI (command-line interface) and Kilo Desktop. Its Claude marketplace listing presents this as "one agent across your workflow" and says that a user's sessions and context follow them from tool to tool. As the listing puts it, "You describe a task once instead of re-explaining it in every tool."